Task metrics and business-impact metrics are the two groups of success criteria for a Claude customer support chatbot, defined with the support team as measurable benchmarks and goals. The task group evaluates how well Claude performs its defined tasks and has seven members: query comprehension accuracy, response relevance, response accuracy, citation provision relevance, topic adherence, content generation effectiveness and escalation efficiency. The business group evaluates the impact of employing Claude for support and has four: sentiment maintenance, deflection rate, customer satisfaction score and average handle time.